A team runs a nightly invoice-matching agent on Claude Opus 5.5 that nobody watches. Hoping to cut the bill, a developer proposes leaving Claude's between-step notes hidden, reasoning that text which never reaches a screen costs nothing.

Hiding them saves nothing. These notes are progress updates, short messages that Claude writes between tool calls about what it found and what comes next. Each arrives as its own thinking block, empty by default. Setting `thinking.display` to `"updates"` on the Messages API, with the `thinking-display-updates-2026-08-18` beta, fills in the text. Either way, an update that Claude writes is charged as output tokens at its full length.

The displayed text is a summary of a fuller note, so a cost estimate built on the visible words can mislead. Whether to show updates is a decision about the interface, since billing is the same in both cases.